**Picking excluded roles versus assigning people to them**

*I found the exclusion selector for Inference hooks, but where do I add actual people? And can anyone on the settings page edit it?*

The selector works on roles, not individuals. With **Limit by role** on in the Inference hooks settings (Claude Enterprise), you choose roles in the selector whose placeholder reads **Select roles to exclude**. Deciding who holds each role happens on the roles admin page, **Manage roles**. Changing exclusions requires identity management permission.

The list starts out empty. Until you add a role, every governed request is inspected by your AI security server, the endpoint that returns allow or deny verdicts. The exception is when **Inspect** is set to **Only selected roles**.